Aaliyah is building a marketplace for Model Context Protocol (MCP) servers. Her prototype calls the official MCP Registry every time a visitor loads a page, and she is unsure whether that is how the service is meant to be used.

Her marketplace is a downstream aggregator, a service that takes metadata from the MCP Registry and presents it to others. Aggregators are expected to use the MCP Registry API to pull new metadata on a regular but infrequent basis, for example once per hour. Aaliyah should replace the per-visit call with a scheduled job at roughly that pace and show visitors the metadata from the latest pull. The MCP Registry is currently in preview, so her job should also cope with breaking changes or data resets before general availability.